**After I lowered `MaxTokens` to 1024 in our .NET app, a colleague warned that I may have changed the timeout as well. Those two aren't connected, are they?**

They are connected, as long as you rely on the default. In the Anthropic C# SDK, a non-streaming request to the Claude API times out after 10 minutes by default. When `MaxTokens` is below 20,000, though, the default shrinks, and it can go as low as 30 seconds. A value of 1024 is under that threshold, so your requests get less than the full 10 minutes.

If you want to pick the number yourself, give the client a `TimeSpan` in its `Timeout` option:

```csharp
using System;
using Anthropic;

AnthropicClient client = new() { Timeout = TimeSpan.FromSeconds(42) };
```

That overrides the default for the whole client.